Two extra actions apply to some organizations attaching a customer-managed encryption key (CMEK), such as a Google Cloud KMS key, to a Claude Platform workspace. After picking the workspace on the Data retention page in the Claude Console, they select **Standard data retention**, because **Encryption key** stays hidden until then. After clicking **Save**, they click **Accept** on the data retention terms. The organizations affected are those with legacy zero data retention, known as Legacy ZDR. For them too, an attached key can't be removed or replaced.